Ten instruction-only skills for Google Ads work are bundled in one plugin that appears under both the Marketing and APIs categories of the Claude marketplace. They support the plugin's stated tasks of auditing campaigns, validating conversion tracking and prioritizing profitable improvements. The plugin that carries these 10 skills is Google Ads Optimizer, made by Automations.app.